**Q: We're planning to collapse our multi-agent setup into one agent. Has Anthropic shipped anything that does some of the legwork, or is it all manual?**

It has. Diane Sarkis's October 22, 2026 article for Anthropic, "Building agents: When to fold subagents into your main agent loop," said the company had recently released a set of Claude API skills that can help with most of the work of moving a multi-agent system to a single agent loop. The article listed four:

```
/claude-api build-eval
/claude-api prompt-audit
/claude-api hillclimb
/claude-api cost-optimize
```

In that order, they help create evals, flag instructions written for older models, improve an app iteratively against an existing eval, and propose savings on a given design.